A Python script that asks `claude-opus-5-6` a security question should print one of two things: the answer's text blocks, or a notice that a safety classifier declined the request. The notice is the API's explanation when there is one and a fixed sentence otherwise.

```python
client = anthropic.Anthropic()

response = client.messages.create(
    model="claude-opus-5-6",
    max_tokens=1024,
    messages=[
        {"role": "user", "content": "What makes a SQL query open to injection?"}
    ],
)

if response.stop_reason == "refusal":
    details = response.stop_details
    explanation = details.explanation if details else None
    print(explanation or "This request was declined.")
else:
    for block in response.content:
        if block.type == "text":
            print(block.text)
```

The deciding line, placed ahead of any access to `response.content`, is the Anthropic Python SDK refusal check, `response.stop_reason == "refusal"`.